A board-game rules bot sends the same long rulebook with every question, and most of those tokens are served from the prompt cache. Its developer wrote a cost estimator for Claude Fable 5.1 that prices cached tokens as a fraction of the input rate, and asks whether the fraction must change for the newer model.

It can stay. On Claude Fable 5.2 and Claude Mythos 5.2, cache reads, which cover both hits and refreshes, are charged at 0.025 times the base input price. Claude Fable 5.1 and Claude Mythos 5.1 use that multiplier too. What changes is the base: at $8 USD per million input tokens, the 5.2 models' cache reads come to $0.20 per million tokens. Cache read pricing varies by model, so the estimator shouldn't assume this figure for others.